Each quarter, Gareth in operations updates a workbook, writes a report from it, builds slides from the report and emails the result to directors. His workaround is to paste pieces of each file into a separate chat window, explain the background again every time, and then paste the edits back by hand.

Claude for Microsoft 365 is the better match. It runs as sidebars in Excel, PowerPoint, Word and Outlook, the four applications his quarterly routine passes through. It is best for two things that his workaround lacks: editing in place and carrying context across documents.

In practice, Gareth works with Claude through the sidebar of whichever application he has open. He uses Claude for Excel on the workbook, Claude for Word on the report, Claude for PowerPoint on the deck, and Claude for Outlook on the email.